Before asking Claude about company data held in Sisense, a person should confirm two things. First, their Sisense account has to sit on an instance with Sisense Intelligence (Cloud-Linked Features) turned on. Second, they must already have access to the data their questions concern. These are the stated requirements for connecting the Sisense MCP connector from the Claude marketplace.